**Troubleshooting: a Claude model is missing from the on-demand compaction list after a platform move**

*Situation.* Your service uses on-demand compaction, the beta Messages API feature in which the `compaction` parameter makes Claude return a conversation summary rather than a reply. You are moving from the Claude API to Google Cloud or Microsoft Foundry and cannot find your model among those supported at the destination.

*Check 1: Is the model Claude Mythos Preview?* The Claude API supports the feature on it, but Claude Models on Google Cloud (both Anthropic managed and Google managed) and Microsoft Foundry (hosted on Anthropic) leave it out. That omission is the only difference between their common list and the Claude API's. Claude Mythos 5, 5.1 and 5.2 are supported on all three.

*Check 2: Is your Foundry hosted on Azure?* That hosting lists far fewer models. It has no Claude Fable model and no Claude Mythos model, and it also omits Claude Opus 5.6, Opus 4.7, Opus 4.6 and Sonnet 4.6. To stay on Azure hosting, use Claude Haiku 5.5, Sonnet 5, Sonnet 5.5, Sonnet 5.6, Opus 4.8, Opus 5 or Opus 5.5. To keep a model that it omits, look to Foundry hosted on Anthropic, which lists all of them other than Claude Mythos Preview.

*Check 3: The model is supported, but did the beta header survive the move?* On-demand compaction is still in beta on these platforms and requires `compact-2026-09-04`. Verify that the header goes out with the request containing `"compaction": {"type": "summarize"}` and with the follow-up requests that send the signed `compaction` block back.